**Recognizing feature, admin-panel and blanket grants in a role's permissions**

A role in a Claude Enterprise organization can be entitled to a single product feature, to an admin-panel permission, or to a group of product features through one blanket mode. The Claude API's List RBAC Role Permissions endpoint, whose role-based access control API is limited to Claude Enterprise organizations, reports all three in the `action` string. A single feature appears under a name like `chat`, an admin-panel permission matches `permission_*`, and a blanket mode reads `capability_access_all` or `capability_access_all_ga`. The resource type that carries this vocabulary is `organization`.